Tool use lets Claude, through the Claude API, work with data that it could not have learned in training. A tool fetches the information and the result enters the conversation. Typical cases are prices as they stand now, the weather today, and the rows in a database. The rule is broad: whatever lies outside the training data, and whatever is specific to the developer's own system, needs a tool to retrieve it.